`->pagingEachItem()` and `->getItems()` read a Claude Admin API list result in different ways in the PHP SDK. The first auto-pages through the results and needs version 0.55.0 or later. The second returns a single page and nothing more. Both apply to the result of `$client->beta->organization->users->list(limit: 10)`, which lists the members of an Anthropic organization.

```php
$page = $client->beta->organization->users->list(limit: 10);
$page->getItems();        // one page
$page->pagingEachItem();  // auto-pages (0.55.0+)
```